**Issue new key (Claude Code self-hosted environments)**

**Issue new key** is the control that creates a replacement environment secret, the credential runner processes use, for a Claude Code self-hosted environment. Self-hosted environments are in public beta on Team and Enterprise plans. An Owner finds the control by going to the **Cloud environments** page at claude.ai/admin-settings/cloud-environments and opening the environment's **Configuration** tab. After issuing the key, roll the new secret out to the runners, and then have the Owner revoke the old secret on that same tab. This procedure covers a lost secret or a planned rotation, not a suspected leak.